Default routing is the mode of server-side fallback (a Claude API beta) that you get by setting `fallbacks` to `"default"` with the `server-side-fallback-2026-07-01` header:

```json
{"fallbacks": "default"}
```

When a safety classifier refuses the request, the refusal's category selects the model that runs next. Anthropic sets this routing for each model and can change it. Because the value is a string, there is no entry on which to set options. To control a fallback model's settings, name the models in a list.